**Refactoring hazard: moving `feed_messages` into a block in Ruby**

A refactor that relocates one line can change who owns the conversation in the Claude Ruby SDK's tool runner, a beta helper that calls the Messages API and runs tools in a loop. Consider this starting point:

```ruby
runner = client.beta.messages.tool_runner(
  model: Anthropic::Model::CLAUDE_OPUS_5_6,
  max_tokens: 1024,
  max_iterations: 10,
  tools: [GetWeather.new],
  messages: [{role: "user", content: "What's the weather in Seattle?"}]
)

message = runner.next_message
runner.feed_messages({role: "user", content: "Also check Portland."})
runner.params.update(max_tokens: 2048)
runner.run_until_finished
```

`next_message` advances one step and hands control back only after the assistant message and tool result are in the history. The follow-up therefore lands behind a recorded turn, and the runner stays in charge of history. The `update` call edits the request parameters in place.

Suppose a teammate rewrites this as an `each_message` or `each_streaming` block and moves `feed_messages` inside. That call now takes over message history, meaning the runner skips its append for that iteration. The block must then add the assistant message and a tool result itself if the turn is to count. Reassigning `runner.params[:messages]` inside such a block has the same effect. These two actions, in these two kinds of block, are the only ways to take over in Ruby.

Reviewers who come from Go can miss the hazard because their runner has no equivalent trigger. In the Go SDK, a statement such as `runner.Params.MaxTokens = 2048` between `NextMessage(ctx)` calls influences the next API request, and the assistant message and tool results are appended regardless of what happens to `Params`.